**Q: I arrowed down to a row in the layer list in Claude Design, hit Delete, and a completely different layer vanished. What happened?**

Moving to a row doesn't select it. In the list of layers inside Claude Design's properties panel, Delete, Backspace, and cut (Cmd+X, or Ctrl+X on Windows) act on whatever is currently selected on the canvas, and that may be a different layer from the row you moved to. Press Cmd+Z (Ctrl+Z on Windows) to undo the deletion. Then move to the row you want and press Return (Enter on Windows) first, which selects that layer on the canvas, before deleting or cutting. Press Return only once on a text layer, since a second press starts editing it.